**Member count is 46, we have 50 seats, and none are free. Where did four go?**

*Claude Enterprise. Nobody new has joined lately as far as I can tell!*

Look at your outstanding invites. On a plan with a finite seat pool, which yours is, every invite in the `pending` state holds a seat although the person hasn't accepted. Four forgotten invites would account for the gap.

A held seat is released in either of two ways: you withdraw the invite, or you let it expire. Through the Admin API, listing invites needs the `read:members` scope and withdrawing one needs `write:members`. The rule applies only to finite pools; on plans without a seat pool, an unaccepted invite consumes nothing.